`anthropic` 1.x differs from the 0.x releases of the Claude API's Python SDK in three ways:

- Surface that had long been deprecated was removed.
- The HTTP layer moved from `httpx` to `httpx2`, a maintained fork of `httpx`.
- Python 3.10 became the minimum supported version.

No method was restructured alongside these changes, so the edits they require are almost all mechanical.